**Q: Finance wants protection against a runaway bill on Claude Platform. What are the hard limits, and will they lower our costs?**

Two backstops cap the damage. A Managed Agents session budget is a hard dollar stop on a session, and a workspace spend limit is the final backstop on the whole workspace. Neither one reduces what a task costs. The budget control that saves per-task money is the task budget, which the model sees and paces itself against; it is in beta and not available on every current model.

Watch for one gap. On the Default Workspace, the workspace spend limit can miss some usage, such as Managed Agents sessions. The organization's spend limit covers that usage, so rely on it if your sessions run there.